Claude users who want one of their own chats placed inside a private project of theirs gained a way to do so, in beta, as announced on Dec 14, 2026. Subscribers on the Pro, Max, and Ultra plans are the ones covered. Anthropic published the change in the Claude changelog with a Beta label, under the title "Move chats into projects."